Users who route Claude Code through a custom `ANTHROPIC_BASE_URL` gateway can override the names and descriptions attached to models, using the `ANTHROPIC_DEFAULT_*_MODEL_NAME` and `_DESCRIPTION` variables. With release 2.1.118, dated April 23, 2026, those overrides took effect for gateway setups in the model selection list opened by the `/model` command.